Requiring a tool call through a request parameter is rejected by Claude Sonnet 5.6, and the rejection reaches token counting requests as well as Messages API requests. Applications built for Claude Haiku 4.5, Haiku 5.5, Sonnet 4, Sonnet 4.5, Sonnet 4.6 or Sonnet 5 are the ones exposed. They receive a 400 error with the text `tool_choice: type "tool" and "any" are not supported for this model.` The setting to search for is `tool_choice` with type `any` or `tool`, spelled `toolChoice` in Java and PHP and `ToolChoice` in C# and Go.